**Requests that land on the wrong backend**

A site reliability engineer, Bogdan, runs several copies of an MCP server behind a load balancer that uses a cookie to send each client back to the same copy. From the MCP Inspector, his follow-up requests end up on other copies.

The fix is `cookieJar` in the server's Inspector catalog entry. It defaults to `false` and applies to Streamable HTTP and SSE servers. When it is `true`, the Inspector keeps an in-memory cookie jar for the connection, which is what routing by cookie affinity needs.

```json
{
  "type": "http",
  "url": "https://api.example.com/mcp",
  "cookieJar": true
}
```

The jar is narrow in scope. Cookies last for one connection, so reconnecting starts without them. They are never written to disk, and they are never sent to another origin.